The `Session_Share_` codes in `ZoomVideoSDKErrors` are the share errors of the Zoom Video SDK for Windows. Five are defined, with consecutive values from 6001 to 6005. The group begins with `Session_Share_Error` and ends with `Session_Share_Internal_Error`. In the Windows API reference that ships with the partner-built Zoom plugin (anthropics/knowledge-work-plugins), they follow the audio and video errors.

```cpp
// Share errors
ZoomVideoSDKErrors_Session_Share_Error = 6001,
ZoomVideoSDKErrors_Session_Share_Module_Not_Ready = 6002,
ZoomVideoSDKErrors_Session_Share_You_Are_Not_Sharing = 6003,
ZoomVideoSDKErrors_Session_Share_Type_Is_Not_Support = 6004,
ZoomVideoSDKErrors_Session_Share_Internal_Error = 6005,
```